**After upgrading, the Claude Code SDK seems to want a newer zod than my project has. Which version is the minimum?**

The minimum became zod 4. The Claude Code release notes listed an SDK change that set the minimum zod peer dependency to this range:

```
^4.0.0
```

The same entry appeared twice, first under version 2.1.0 (January 7, 2026) and again under version 2.1.2 (January 9, 2026), with the same range both times. A zod version below 4.0.0 falls outside `^4.0.0`, so a project on an older zod needs to move to a version that satisfies the range. Both entries were tagged as SDK changes.